Scopes reach a Claude Compliance API key in one of two ways: by timing or by choice. When the moment of creation determines them, the key is a Console Admin API key, recognizable by `sk-ant-admin01-`. When someone picked them while creating the key, it is an Enterprise Admin API key with the prefix `sk-ant-api01-`. If everything picked was a Compliance API scope, that Enterprise Admin API key also goes by the name Compliance Access Key.